**How do I tell which Faraday connector tools are just looking and which ones alter things? And does a lookup pull actual consumer records into Claude?**

The tool name's prefix tells you. In the Faraday connector for Claude, read tools match `list_*` or `get_*`, and they return configuration and statistics. Write tools match `create_*`, `update_*` or `delete_*`, and those change your Faraday account. For example, `get_account` follows the read pattern, while `create_cohort` and `delete_upload` follow the write pattern.

On your second question, the connector's listing says that catalog and configuration reads return field metadata and counts, not raw consumer records.